**Setting `applies_to_all_workspaces` to `false`**

`applies_to_all_workspaces = false` limits a federation rule to specific workspaces in the Anthropic Terraform provider. Set the rule's own `workspace_id` in the same apply. After that, the rule is enabled only in the workspaces on its `workspace_ids` list. That list can hold more workspaces than the single one you set, so it is the place to check the rule's actual reach.

```hcl
# arguments on anthropic_federation_rule
applies_to_all_workspaces = false
workspace_id              = "wrkspc_00000000000000000000000"
```